**Q: Odd one. My handler has always read `stdout` from Claude's code execution results, and today one response didn't have it. Is this a bug?**

Probably not; check the block's `type`. When the Python code that Claude ran with the code execution tool called the web search tool, the Messages API returns an `encrypted_code_execution_result` block in place of `code_execution_result`. That block holds standard output in encrypted form, in a string field named `encrypted_stdout`, and it has no `stdout` field. The rest looks familiar: you still get `stderr`, a numeric `return_code`, and a `content` array of `code_execution_output` blocks that each have a `file_id`. Add a branch for `encrypted_code_execution_result` so that your handler stops expecting `stdout` whenever the code used web search.